**Large calls bounce off an Express server**

Jonas added file uploads to the TypeScript MCP server behind his design agency's Claude connector. He started from `createMcpExpressApp()`. Some larger calls are now refused before they reach his tool.

That helper adds `express.json()`, and by default this parser refuses a call over 100 KiB. Express can also log a call that the parser can't read, including its `requestState`, the value that his server returns on the first call of an upload.

A server that supports Claude file transfers (the experimental File Uploads and Downloads extension, where breaking changes are expected) shouldn't use `createMcpExpressApp()`. It also shouldn't run a body parser on `/mcp`, unless it needs one for lazy authentication. Jonas uses plain Express with `@modelcontextprotocol/server` 2.4.0:

```ts
const app = express();
app.use(hostHeaderValidation(HOSTS), originValidation(HOSTS));
app.use("/mcp", signIn);
const handler = toNodeHandler(createMcpHandler(makeServer, { responseMode: "json" }));
app.all("/mcp", (req, res) => handler(req, res, req.body));
```

He defines `HOSTS`, the `signIn` middleware and `makeServer` himself.